# Questions and answers: IAM permissions for the Activity Feed on Claude Platform on AWS

**What am I granting access to?**
The Compliance API's Activity Feed, where Access Transparency reports views of your covered data by Anthropic staff as `anthropic_access` events. On Claude Platform on AWS, callers sign requests with AWS credentials, so permissions belong to an IAM principal.

**Which action lets a principal read the feed?**
Grant `aws-external-anthropic:ListComplianceActivities`.

**Is that the same action that enables the Compliance API?**
No. Enabling it requires `aws-external-anthropic:UpdateComplianceSettings` on `Resource: "*"`. A principal with the `AnthropicFullAccess` policy already has that action.

**Where is the setting?**
In the Claude Console, open the Compliance page at platform.claude.com/data-controls/compliance and use the **Compliance API** toggle.

**How can I tell whether the Compliance API is already on?**
Request the feed and look at the reply. Any list confirms that it is on, including a list with no entries. When it is off, you get a 400 error with this message:

```text
Compliance API is not enabled for this organization
```

In that case, switch on the toggle, give it about 1 minute, and repeat the request.

**Does a similar toggle control Access Transparency itself?**
Access Transparency turns on automatically for an individual workspace on Claude Platform on AWS when you turn on Enterprise Frontier Safeguards for that workspace or attach a customer-managed key to it. Once it has been activated this way, you can't turn it off.